A freelance web developer works from a borrowed laptop and uses Claude Code only through a browser tab. A client tracks tasks in Jira, and she wants Claude Code to pull those issues into her session. Browsing the Claude marketplace, she finds Atlassian Teamwork Graph CLI, which connects Claude Code to Jira issues, Confluence pages and Bitbucket PRs. It is the wrong choice for her setup. Atlassian built that plugin for coding agents like Claude Code in the terminal or desktop, and its listing carries a note: "If you're using Claude Code in the browser, install the Atlassian Rovo MCP plugin instead." So she installs Atlassian Rovo MCP. Should she move to the terminal or desktop app later, Teamwork Graph CLI would fit, set up with `/twg-setup`.